Tool `description` values are the text in a Claude API tool definition that is worth enriching when Claude makes invalid calls. An invalid call, such as one without a required parameter, usually means there wasn't enough information for Claude to use the tool correctly. Fuller descriptions address that shortage directly, so the recommended fix during development is to add detail to them and try the request again.